**Q: How long does srt's Windows profile grant take?**

Expect minutes the first time on a large profile. The profile read grant in the Anthropic Sandbox Runtime's Windows alpha lets sandboxed commands read listed directories of your user profile, and its first run sets an entry on every file under the granted directories and on the excluded ones. No other session of yours can start while that run is in progress.

Later refreshes do less work. A refresh reads one access list per recorded path and writes only what changed.